The `user.custom_tool_result` event, as an async tools client sends it to a Claude Managed Agents (beta) session, is made of four fields. `type` names the event, `custom_tool_use_id` holds the ID of the call being answered, `content` is a list of blocks with the output, and `is_error` says whether the tool failed. As a Python dictionary, with `call_id` taken from the `id` of the `agent.custom_tool_use` event:

```python
{
    "type": "user.custom_tool_result",
    "custom_tool_use_id": call_id,
    "content": [{"type": "text", "text": "Deployed to staging."}],
    "is_error": False,
}
```